# Troubleshooting: Parsing Invites Returned by the Claude API

These entries cover mistakes in code that reads the `OrganizationInvite` object returned by the Claude API's Get Invite endpoint, `GET /v1/organizations/invites/{invite_id}`. Each fix is based on the endpoint's example 200 response.

**The creator prints as a whole structure instead of an ID.** The parser treated `created_by` as a string. In the example it is an object:

```json
"created_by": {
  "type": "user_actor",
  "user_id": "user_01WxYzAbCdEfGhJkMnPqRsTu"
}
```

Read `user_id` inside `created_by` to get the ID. The nested `type` there is `"user_actor"`.

**Date arithmetic fails with a type error.** The code expected numbers. The example gives `invited_at`, `expires_at` and `accepted_at` as timestamp strings, for instance `"2024-10-30T23:58:27.427722Z"` for `invited_at`. Parse them into date values before comparing. The example's fractional seconds also vary in length: `accepted_at` is `"2019-12-27T18:11:19.117Z"` with three digits, while `invited_at` has six, so a parser fixed to one length would reject one of them.

**Group IDs fail to load into a text field.** `rbac_group_ids` is an array of strings in the example, even though it shows only one element. Iterate over it rather than reading it as a single value.

**A lookup for the role or status finds nothing.** Check the level at which the code is searching. In the example, `email`, `role` and `status` sit at the top level of the object, not under `created_by`, with the values `"user@example.com"`, `"admin"` and `"pending"`.